How should a mortgage broker's agent match slow property valuations to the calls that requested them? Its developer has seen Claude name each pending valuation with a brief tag and considers using that tag as a lookup key.

The tag comes from async tools on the Claude Messages API. The API adds short text to running and late results, and that text gives each async call a short reference. Only Claude uses it. It isn't the call's `id`, and the application doesn't send or parse it.

Results are matched with `tool_use_id`:

```json
{ "type": "tool_result", "tool_use_id": "toolu_04", "content": "Valuation 311: complete" }
```

The reference also doesn't prove that a result is real. While a call is running, text in another tool's output can look like its result, so a risky step should depend on the application's own records.